At 9 a.m., the owner of a pet-sitting marketplace opens her internal dashboard and sees Claude usage drop off sharply since dawn. She wonders whether the booking assistant is down or the numbers are simply incomplete.

The answer is in the response her dashboard already receives from the Usage and Cost Analytics API, a beta API that takes the `anthropic-beta: analytics-usage-cost-2026-08-24` header. Responses from both `/v1/organizations/analytics/usage` and `/v1/organizations/analytics/cost` always carry `data_refreshed_at`. Anything used after that timestamp is either absent or only partly counted. Figures from before it aren't guaranteed to be complete either.

Her developer prints the timestamp above the chart and shades the hours that follow it. He also handles one special case: if the requested range has no available data at all, `data` comes back empty and `data_refreshed_at` is `null`, so the code checks for `null` before parsing a date.